**The standard custom connector steps for a tunneled server**

The standard connector steps are performed in claude.ai by an Owner or Primary Owner of a Claude Enterprise organization, for an MCP server behind a tunnel:

1. Open **Organization settings > Connectors**, click **Add** or **Add connector**, and select the custom connector option, choosing **Web** if a type is requested.
2. Enter the connector URL, check or enter the name, and choose the authentication settings.
3. Keep **Tunnel OAuth configuration** off and click **Add**.

The Owner needs the URL, the authentication settings, and any OAuth client ID beforehand. A tool call through the tunnel confirms the route.